**Are optional fields actually tamper-evident in the Access Transparency log, or is "optional" a polite word for "unchecked"?**

They are checked, with one condition on your verifier. The transparency log (beta, part of Claude's Compliance API) has leaf versions, fixed field sets, and version `0x02` adds the optional `user_profile_id`. Suppose an optional field is removed from the event you are served, added to it, or given a different value. The event then fails verification, whichever leaf the log holds for it.

The condition is that this guarantee covers verifiers that rebuild a leaf version containing that field. For `user_profile_id`, that means your verifier has to rebuild version `0x02`. Version `0x01` has no such field, and fields outside a version's set are ignored.